A wedding florist wants one email to a venue coordinator and has never connected her mailbox to Claude. She wonders whether a single message, with no mail setup, is enough to bother with. Anthropic's Small Business plugin includes the outreach-composer skill, which is meant for any case where outreach copy to prospects or customers is the deliverable, even a single message.

When no mail connector is available, the skill runs draft-only, so the florist can paste the copy anywhere she likes. She can ask in plain words. The phrasings the skill lists include "write this cold email," "draft a follow-up," "I need a sequence for this list," "nudge the people who didn't reply," and "write it but don't make it sound like a robot."